**Q: The ip-legal intake asks for client and counterparty names, so I figured it screens for conflicts, and that closing a matter deals with retention. Does it?**

It does neither. The matter-workspace skill in the ip-legal plugin (Anthropic's claude-for-legal repository) lists both among the things it does not do. It runs no conflicts check: conflicts are the job of the practitioner or firm, and the intake interview only captures what the user declares. It also does not enforce retention. Running `/ip-legal:matter-workspace close <slug>` archives a matter by moving it to `matters/_archived/<slug>/` and does not delete it, and retention policy is out of the skill's scope.